**Meta-summarization as an advanced strategy**

Meta-summarization, in which Claude summarizes chunks of text separately and then combines the results, belongs to the advanced strategies for complex legal summarization that go beyond standard prompt engineering techniques. Two situations make it essential: a document that exceeds Claude's context window, and multiple related documents that are summarized together. If the whole document fits in the context window, the method is not strictly necessary. Even then, it often captures important details that a single summary of the full text missed. Anthropic's Python example of the technique defaults to Claude Opus 5.6 (`claude-opus-5-6`).